**Q: Do users of the sample Zoom Team Chat bot have to type commands exactly, in lowercase?**

No. The command router in the Zoom plugin's Team Chat chatbot example lowercases the user's text (the payload's `cmd` field) and tests whether it contains a keyword, so "PING" matches as well as "ping".

```javascript
else if (cmd.toLowerCase().includes('ping')) {
  await sendTextMessage(toJid, accountId, 'Pong! 🏓');
}
```

There are three sample commands, checked in this order. `help` lists the available commands, `ping` replies "Pong! 🏓", and `demo` sends a message with buttons through `sendMessageWithButtons`. Text that contains none of them is echoed back after `You said:`, followed by `Type "help" to see available commands.`